The brand-style skill in Anthropic's Small Business plugin ends an update with one line from Claude on what changed. Claude then offers the Monday brief (`/monday-brief`) or the `business-pulse` skill ("how's the business doing?") so that the first branded page arrives immediately. The skill caps these suggestions at three offers and says never to repeat one that the owner declined in the same session.